Pricing, in the Claude Platform documentation, is the page that holds the full price list (https://platform.claude.com/docs/en/about-claude/pricing). Batch discounts and prompt caching rates are part of that list. Batch API requests are 50% off, while the price of a cache read depends on the model. Reads cost 10% of the base input price, with exceptions: 2.5% on Claude Fable 5.2, Claude Mythos 5.2, Claude Fable 5.1 and Claude Mythos 5.1, and 5% on Claude Opus 5.6, Claude Opus 5.5, Claude Sonnet 5.6 and Claude Sonnet 5.5.